**Q: I assumed every Claude organization has to sit under some top-level company account. Ours is only for API work and I can't find one. Is something misconfigured?**

Probably not. A Claude Console organization, the kind used for building with the Claude API, is allowed to stand alone with no parent above it.

The top-level account you have in mind is called a parent organization, and a company normally has one when it has Claude Enterprise. The parent holds linked organizations, and those can be of either kind: Claude Console organizations or Claude Enterprise organizations, the latter being for Claude apps such as claude.ai. So a company with Claude Enterprise might have one parent holding an Enterprise organization for its staff and a Console organization for its developers.